**The organization-level Chat and Cowork unified setting and role-based access**

Chat and Cowork unified, the Enterprise setting for the new unified Claude experience that joins chat and Cowork, exists at both the organization level and the role level. Role grants work only while the organization-level setting is on. Turning it on has a broad effect: every member with the User, Admin, Owner or Primary Owner role gets access at that point, alongside the custom roles that include the capability.